A museum is digitizing its archive, and its cataloguing agent must apply the same tagging step to 600 scanned letters. The lead currently hands letters to helpers a group at a time, waiting for each group to finish.

Claude Managed Agents (beta) offers dynamic workflows for this: the agent writes a program that runs many agents in phases, and the server executes it in the background as a workflow run. They suit every agent that uses other agents and any job with many pieces, such as reviewing hundreds of documents, cross-checking many sources or repeating one step across many items. A roster, the list of agents a coordinator delegates to, is bound by a session's 25 child threads. When pieces outnumber what it can run at once, a run finishes them without batching. Outside Amazon Bedrock, enable it with `multiagent: {"type": "multiagent_20261001", "workflows": {"type": "enabled"}}` and set a session budget.